# How to switch models in the Agent SDK workshop and check the result

Anthropic's Agent SDK workshop, built on the Claude Agent SDK's Python API, lets you run its agents on any model ID that your API key can access.

**1. Prepare a baseline.** Write down 5–10 test prompts covering what the agent should handle. Run them and mark each pass or fail by hand.

**2. Pick a model.** The workshop lists three:

| Model ID | Workshop's description |
|---|---|
| `claude-sonnet-4-6` | The default; fast and cheap |
| `claude-opus-4-6` | Slower and pricier, highest quality |
| `claude-haiku-4-5` | Fastest; good for sub-agents |

**3. Change `MODEL` in `config.py`.**

```python
MODEL = "claude-opus-4-6"
```

**4. Consider sub-agents separately.** Sub-agents are the workers that the main agent launches on demand, and they can run on a different model from the main agent. All of the starter sub-agent configs use `"haiku"`.

**5. Watch the cost line.** After each turn the SDK prints the cost:

```
[done — 3 turn(s), $0.0234]
```

As rough figures, the four-stage guided demo at default settings costs under $0.10 with Sonnet and perhaps $0.30–0.50 with Opus. Spending in the breakout exercises depends on how much you run; a dollar or two covers an active session.

**6. Rerun the prompts.** A model switch is a config change, and the test prompts should be run after every config change. Score them again and look for regressions, meaning prompts that now do worse than before. The same check applies to other changes, such as enabling a sub-agent.